**Q: Experienced API user, first week on Claude Fable 5.2. Which knob trades reasoning against speed and spend?**

That knob is the effort parameter. On Claude Fable 5.2 (`claude-fable-5-2`), effort is the control for three things: thinking depth, latency, and cost. The model uses adaptive thinking, meaning it decides how much to think, and effort steers that decision. Since adaptive thinking is always on for this model, switching it off isn't an alternative way to save time or money.

Choose a level for each workload. If your product has a multistep research agent and a separate step that drafts a spreadsheet, decide on effort for each one individually. A request to Claude Fable 5.2 on the Claude API that doesn't set effort runs at the default, `high`.